**Session storage in the Claude Agent SDK**

Session storage lets an application built on the Claude Agent SDK persist agent sessions to its own backend. It is the feature to consider when an agent is deployed as a service. Each session is identified by a session ID, which the SDK reports in the `ResultMessage` at the end of the loop and which an application can save for potential resumption later.